**Q: I remember the TypeScript SDK getting full management of Admin API keys, including delete. I'm planning a cleanup script around that. Anything I should know?**

Leave deletion out of the plan. Version 1.21.0 of the Anthropic TypeScript SDK (2026-12-14) did add reading, updating and deleting Admin API keys, but version 1.24.0 (2026-12-21) removed the endpoint that deletes them a week later.

The 1.24.0 removal named only the delete endpoint. Besides reading and updating, version 1.21.0 had added listing Admin API keys, filtering the API key list by type and by principal, and `key_type`. A script can use those additions to take inventory of keys, but it should not depend on the delete endpoint that 1.21.0 briefly offered.